The Foundry client for C#, along with extra client methods that take positional parameters, was recorded as new on two dates in December 2025. Both additions appeared under the 2025-12-01 release and again under the 2025-12-10 release. Those releases were versions 0.1.0 and 0.2.0 of `Anthropic.Foundry`, the Foundry package of the Anthropic C# SDK.